**Why Claude Code keeps working when network access is None**

A cloud environment with no outbound access on the session's network still runs Claude Code, and code in the session can still make many Claude API calls. Both kinds of traffic go to the Anthropic API by a path outside the allowlist. The exception is blocked Claude API calls from your code, which include Messages, Files, and Managed Agents requests. From the week of December 14, 2026, these fail in Anthropic-hosted **None** or **Limited** sessions when they use another organization's credential, a category that includes your Claude Console API keys.